**Looking for a phone-safe key**

"Which kind of API key is safe to put inside an iPhone app?" asks a freelancer building a knitting pattern helper that sends questions to Claude straight from the device.

What she needs is App Attest, a separate authentication option on Claude Platform that sits alongside API keys and is not a variety of them. Each installation proves through Apple's App Attest service that it is a genuine, unmodified build. Anthropic then issues a 1-hour token that bills her workspace and can only send messages and count tokens. The token identifies the app, so per-user logic stays in her code.

iOS and macOS apps use App Attest through the Claude for Foundation Models Swift package (beta, OS 27 betas required, APIs might change). She creates an app integration in the Claude Console and passes its client ID to `.appAttest(clientID:)`. It works only on physical devices calling `api.anthropic.com`.